**direnv swaps my environment variables when I move between folders, so I figured Claude Code's shell commands would get them too. They don't seem to. Why?**

direnv does that in your own shell, but Claude's Bash tool doesn't pick up such per-directory changes by itself. You can fix it with two Claude Code hooks working together. A `SessionStart` hook loads the variables for the directory where you launched Claude Code. A `CwdChanged` hook loads them again whenever Claude moves to another directory. Have both hooks write their output to `CLAUDE_ENV_FILE`. Claude Code executes that file as a script preamble ahead of every Bash command, which is how the variables reach the commands Claude runs.